**Getting Claude to apply an MCP builder's know-how consistently**

A developer who has connected Claude to a service through an MCP server usually knows the workflows and best practices for that service already. Capturing that knowledge so Claude applies it consistently is the role Anthropic's skills guide gives to skills, which it calls the knowledge layer on top of the server. In the guide's view, getting the MCP server working was the hard part.